Developers at a game studio report that they can't add files to their projects in Claude Desktop on third-party (3P). The administrator checks `allowedWorkspaceFolders`, the managed list of folders users may attach, and finds only a code repository and a Dropbox folder.

In Claude Desktop 20.24353.0 or later, when the list leaves out `~/Claude/Projects`, the app stores project files in `Claude/Projects` inside a listed folder that is in the user's home folder. It skips some folders when choosing, such as code repositories and Dropbox folders. If the list has no folder that the app can use, users can't add files.

The administrator adds an ordinary folder in the home folder to the list, such as `~/Documents/Claude`. Project files are then kept in `~/Documents/Claude/Projects`, and anyone with whom a user shares that listed folder can read them.